Onboarding a new engineer from a script might mean sending an invite, setting a role and adding the person to a workspace. A platform team may also want code that manages API keys or service accounts, configures workload identity federation or customer-managed encryption keys, or fetches rate limit, usage and cost reports. On Claude Platform, these tasks go to the Admin API. Two jobs go elsewhere: messages to Claude, which the Admin API never sends, and end-customer profiles, which the separate User Profiles API handles.